**Two Morgan Stanley executives on Claude agents, in their own words**

Anthropic's December 18, 2026 article about Morgan Stanley's work with Claude quotes one executive from each of the two businesses using agents. Their claims have different emphases.

**Sharon Yeshaya, Chief Financial Officer of Morgan Stanley,** spoke about results in the present. "We're no longer talking about what AI might do. We're seeing it work in production, tackling some of the most time-consuming work in Finance," she said. She then turned to controllers, the finance staff who work out why records don't match: "Together with Anthropic, we're putting the expertise of our controllers to work in an entirely new way—solving problems faster, strengthening our controls, and giving our people more time to focus on judgment and insights that matter most. And we're just getting started."

**Jessica Zoob, Chief Executive Officer of Morgan Stanley Fund Services,** the business that provides back-office operations for hedge funds, spoke about potential. "AI agents have the potential to fundamentally change the economics of fund administration," she said. Her reasoning began with a historical pattern: "Every new client and layer of complexity has historically meant more manual work." Claude, in her view, lets the business start to break that link by absorbing complexity into its workflows.

Zoob also set out how far she wants the change to go. The ambition, she said, is "to agentify the business, not just automate individual tasks."